Amara, a content manager, has three worries about drafting with Claude: a reworded tagline, a statistic that came from nowhere, and an unreleased detail slipping into copy. Repeating those warnings in every message is tiresome.

The place for them is the instructions of a Claude project, since each chat started in the project uses its files and instructions. For a brand project, wording like this covers her concerns:

```text
Treat the brand guidelines as rules and use approved lines word for word. Take quotes, figures, and customer names only from the files in this project, and tell me when they don’t have what a piece needs.

Anything in a file marked DRAFT or EMBARGOED stays out of copy until I say it is public. Do not post or send anything.
```

Amara copies this into her project's instructions and changes the details to match her team.